# Code review: summarizing a Compliance API remote session listing

This Python function processes the parsed JSON from `GET /v1/compliance/apps/sessions/remote`, which lists Cowork sessions that run in Anthropic-managed cloud environments.

```python
def summarize(body, state):
    for s in body["data"]:
        if s["status"] not in ("active", "paused", "archived", "failed"):
            raise ValueError("bad status")
        if s["slack"] and s["slack"]["workspace_id"].startswith("E"):
            s["kind"] = "enterprise_grid"
        if not s["tags"]:
            s["label"] = "untagged"
    state.save_permanently(body["next_page"])
```

**Status check.** The tuple omits `pending`, which the list endpoint returns alongside the four states shown. The `raise` is also wrong, since an unrecognized `status` is to be treated as an unknown state and not as an error.

**Slack check.** `slack.workspace_id` is Slack's identifier of the workspace, such as `T0123ABCD`, or of the Slack Enterprise Grid, such as `E0123ABCD`, when the conversation is recorded under the Grid and not one of its workspaces. It is null when neither is recorded, so `.startswith` can crash. The test is also unreliable, because some older workspace identifiers begin with `E` too.

**Tags check.** `tags` maps each tag key's text to its value's text for tags set on the session itself. The label "untagged" overstates what an empty map means. The map is also empty while the session is in a project or when its tags aren't served, and it can be empty for a session stored under a customer-managed key or if the organization's data is kept for a limited time.

**Token handling.** `next_page` is opaque and its format may change without notice, so it should not be stored long-term or parsed. Send it as the `page` query parameter for the next request, and stop when it is null, which means no rows follow this page.